**The wait tool is an entry in `tools`**

The wait tool, part of async tools on the Claude API, is declared in the request's `tools` like other tool entries. That placement has a consequence for prompt caching: introducing the wait tool partway through a conversation alters `tools`, and the alteration invalidates the cache. The recommended practice is to include it in the very first request, so that later requests don't need to add it.